Mid-stream handover under server-side fallback, the Claude API beta that retries refusals on another model, follows a set sequence. `message_start` has already named the requested model. When the refusal comes, the open block closes, the `fallback` block arrives, and the fallback model continues. It builds only on the first model's `text` blocks; the remaining blocks stay in `content`, but it doesn't read them. Two exceptions apply. A request with a schema might get no fallback at this point, and enabling Resumable Messages changes the rules for which blocks stay.